If Claude calls the `wait` tool and fails to report a result that the application has just delivered, one possible cause is in the stored history. An async tool loop on the Claude Messages API may have saved a turn-ending response with zero `content` blocks and placed the late result, the `tool_result` for the earlier running call, after it. The API allows that sequence, so the request goes through. The remedy is to test each response before storing it and to leave any such empty response out of `messages`.